The cleared state is what a Claude API system message with `clear_at: "next_user_message"` enters after its single rendered turn (beta `mid-conversation-system-clear-at-2026-08-21`, on the models and platforms that support mid-conversation system messages). A cleared message remains in the transcript, costs no input tokens and is still part of the prefix that prompt caching matches. Because removing it would alter that prefix, an application appends fresh copies and leaves the earlier ones where they are.